**Q: I'm new to this. I opened Anthropic's Verification Portal to accept terms for Enterprise Frontier Safeguards on Claude Models on Google Cloud (Anthropic managed), but the card has a different button. What do "Apply" and "View" mean?**

The label shows where your company stands in getting Enterprise Frontier Safeguards (EFS), which is in beta. **Apply** on the **Enterprise Frontier Safeguards** card means an application still has to be submitted, so do that first. **View** means someone at your company has applied already. Look at the application's page: when **Finish setup** appears there, clicking it takes you to the terms. When it doesn't appear, wait for the decision on the application. If neither case explains your lack of access, or the portal won't open, ask your Anthropic account team or contact support.